**Why a thread may not be stored once it holds a summary**

Messages placed ahead of a summary block can keep the API from storing a message thread (beta). The SDK thread helper can produce that layout: after a 404 on its next turn, it resends the complete conversation together with the block as a new create request, unless it gives up `thread`. Should the replay go unstored, every later turn is another replay or goes without `thread`. The sequence begins with `stop_reason: "compaction"`, from token-threshold compaction on the Claude API, Claude Platform on AWS, or Claude in Microsoft Foundry.